To log which policy area caused Claude Fable 5.2 to turn down a request, inspect the response body and not the status code. A request declined by the model's safety classifiers comes back as HTTP 200, so the status alone reveals nothing. Check first whether `stop_reason` equals `"refusal"`. When it does, the policy area that fired is named in the `stop_details` object.